An upgrade is planned for a restaurant-ordering agent that runs on Amazon Bedrock with Claude Sonnet 5.5. Kitchen managers rely on its running notes about which supplier it is checking, and the developer wants to move to Claude Sonnet 5.6 without losing them.

The model list decides this. The notes are progress updates, written between tool calls, and on Amazon Bedrock they are in beta on the Messages API for five models only: Claude Fable 5.1, Claude Mythos 5.1, Claude Fable 5, Claude Opus 5.5 and Claude Sonnet 5.5. Claude Sonnet 5.6 is absent, so the agent can stay on its current model with `thinking.display` set to `"updates"` and the beta `thinking-display-updates-2026-08-18`.

Amazon Bedrock (bedrock-runtime) is a separate platform entry whose longer list includes Claude Sonnet 5.6. There the beta travels in the `anthropic_beta` array of the request body.